**Q: Same non-streaming request, `max_tokens` of 50,000. Our Java service sends it fine, while the Go service errors immediately. Is the Claude API treating them differently?**

The API has no such rule; the check lives in the SDKs. Without streaming, five SDKs refuse a value over 21,333:

- Go returns an error (the field is `MaxTokens`).
- Rust returns an error.
- Python raises `ValueError`.
- TypeScript raises `AnthropicError`.
- Ruby raises `ArgumentError`.

The Java, C# and PHP SDKs and the CLI never refuse, for the models on the Claude models list. They raise nothing up front, and the request runs until its timeout. To fix the Go service, stream the request or keep `MaxTokens` at 21,333 or lower.